**Say I'm studying how Claude for Manufacturing is put together and picture two new skills, one feeding the other. At what point would a contract get written, after both work?**

Before either one is built. A handoff contract is the plugin's standalone file defining the shape one skill emits and another consumes, and a new one is needed whenever a skill's structured output becomes another skill's declared input. The instruction in the contracts README is direct: "Write it before either side." The README says its existing contracts were each written first on purpose, reasoning that defining a handoff after both sides are built means one of them is wrong.